**What did Anthropic actually change about Claude skills in December 2025?**

On December 18, 2025, Anthropic announced three updates meant to make skills easier to deploy, discover and build. Skills are a way to teach Claude repeatable workflows tailored to how you work. The first update was organization-wide management, which lets admins provision skills for their whole organization. The second was a directory of partner-built skills from Notion, Canva, Figma, Atlassian and others. The third was an open standard, Agent Skills, so that skills work across AI platforms. Skills themselves already existed by then, having been introduced in October.